**Q: No jq on my Windows box. What does the PowerShell version of a form auto-answer hook for Claude Code look like?**

PowerShell can parse and produce the JSON itself. This `Elicitation` hook script handles an MCP server's request for user input: it reads the request from stdin, collects the field names from `requested_schema`, and accepts with `DOCS` when `project_key` is the only field.

```powershell
$request = [Console]::In.ReadToEnd() | ConvertFrom-Json
$fields = @($request.requested_schema.properties.PSObject.Properties.Name)

if ($fields.Count -eq 1 -and $fields[0] -eq 'project_key') {
  @{
    hookSpecificOutput = @{
      hookEventName = "Elicitation"
      action = "accept"
      content = @{ project_key = "DOCS" }
    }
  } | ConvertTo-Json -Depth 3
}
```

Any other request produces no output, so Claude Code shows its dialog. Save the file as `.claude/hooks/answer-project-key.ps1` and register it as a command hook that runs through `powershell.exe`.